**"Risk posture" in the Claude for Legal Company Profile**

"Risk posture" is a three-field part of the Company Profile template that Anthropic's Claude for Legal plugins share. **Overall risk appetite** takes one of three values: conservative, middle or aggressive. **What keeps us up at night** asks for "The thing that would be a very bad day". **The question leadership always asks** captures a recurring question from the organization's leaders, and a user who lacks an answer can mark it as not known yet.